**Missing MCP servers after a Claude Code session relocates**

An MCP server that worked a moment ago is disconnected, and the extra folders configured for the old project have been swapped for the new project's set, yet a folder you attached with `/add-dir` or `--add-dir` remains. That pattern follows a change of primary working directory in Claude Code. Project and local-scope servers tied to the old location are disconnected, as are servers from plugins that the move leaves disabled. The command responsible is `/cd`.